At `medium` effort, Claude Opus 5.5 has two results in Anthropic's November 3, 2026 measurement on DeepResearch Bench II, a benchmark for deep research agents. Over the 44 tasks that every setting answered and the judge fully graded, it averaged 59.6% at $1.68 USD per task. Over all 50 tasks it averaged 54.6% at $1.61 USD, with each refused or stopped attempt counted as 0. On the four biology tasks, which are outside the 44, the safety classifiers stopped 11 of its 12 attempts.